**Q: I keep getting emails about the logins I saved in Claude. Which ones are normal?**

Anthropic sends two kinds for saved logins, the beta feature (rolling out gradually on Pro, Max, and Ultra plans in the US) that lets Claude sign in to websites for you. The first kind follows a change. You get an email when:

- a passkey is set up for your logins
- a login is set to "Always allow"
- a login is removed
- you select "Start over" after losing your passkey, which deletes the logins it locked

The second kind reports use: about once a month for each device that uses a login, and up to once a day when a scheduled task signs in. If you don't recognize the activity, log out of all devices, remove the login, and change the site's password.